**Varying effort in a conversation without losing the cache**

To adjust effort partway through a cached Claude API conversation, use a per-message effort change, a beta feature that preserves the prompt cache on models that support it. Otherwise, keep a single effort level from the first request to the last. The setting to leave alone is the top-level `output_config.effort`: its value is rendered into the prompt itself, so a different value on a later request invalidates what was cached.